Safety rules, alert-investigation exceptions, escalation and severity are policy, so Claude may alter those lines only after a person asks and confirms. Reference lines are treated more loosely. Claude can add them with a date, for example a recurring alert with its usual cause, a new connector, a Lesson: line, a Routines entry, a declined hygiene proposal or a playbook's hit and miss counts. The initial save waits for a person to confirm the setup report. This split governs the oncall memory, the shared notes kept by the claude-tag-oncall plugin for @Claude Tag in Slack.